A small team may want Claude to work as an autonomous agent while having little appetite for infrastructure work. Writing an agent loop, standing up a sandbox and runtime, and wiring a layer that executes tools can all be skipped if a managed environment already lets Claude securely run code, run commands, read files and browse the web. Anthropic's product that supplies this environment is Claude Managed Agents (beta).